A long session on a Claude 5.5 model can shed old tool results without altering what anthropics/commerce-agents has stored. The API server edits only its own copy: past a set number of input tokens it removes the oldest tool results before the model sees the request, leaving the latest three (the API default). Nothing changes in the saved history, the signed thinking blocks or the session state of the gates, and each call with a clearing adds a log line reporting the counts. This server-side context editing is enabled, and its threshold set, by `clear_tool_results_above_tokens`.